When one name on the ideas shortlist needs to be modeled, Anthropic's `market-researcher` managed-agent template hands the work to `model-builder`. Routing is done by `scripts/orchestrate.py` in the anthropics/financial-services repository, which turns the handoff into a new steering event. The message that `market-researcher` emits to start this process is called a `handoff_request`.